Every morning a sales analyst's scheduled task produces a market briefing, and this week it arrives with no fresh web results. A few days earlier she had set **Web search** to **Always ask** for herself, a per-user setting in Claude Desktop on third-party (3P) that makes Claude ask before each call to the tool.

When a scheduled task in the Claude tab runs on its schedule in **Auto**, Claude Desktop declines a call to a tool that the user set to **Always ask**, and the run continues without that step. The rule concerns her own choice, not a requirement from the administrator's configuration. The same holds for **Web fetch**.

She can change her preference back at any time under **Plugins > Your plugins > Show all**, in **Built-in tools**; **Default** lets the configuration and permission mode decide.